# Pre-launch checklist for a service built on the MCP connector

Work through these items before shipping a Messages API integration that reaches Model Context Protocol (MCP) servers through Claude Platform's MCP connector.

**Platform.** Confirm that the service runs on the Claude API, Claude Platform on AWS, Claude Models on Google Cloud (Anthropic managed) or Microsoft Foundry. The connector is a beta on all four.

**Model.** Check the request's `model` value against the supported IDs:

- Opus: `claude-opus-5-6`, `claude-opus-5-5`, `claude-opus-5`, `claude-opus-4-8`, `claude-opus-4-7`, `claude-opus-4-6`, `claude-opus-4-5-20251101`
- Sonnet: `claude-sonnet-5-6`, `claude-sonnet-5-5`, `claude-sonnet-5`, `claude-sonnet-4-6`
- Haiku: `claude-haiku-5-5`, `claude-haiku-4-5-20251001`
- Fable: `claude-fable-5-2`, `claude-fable-5-1`, `claude-fable-5`
- Mythos: `claude-mythos-5-2`, `claude-mythos-5-1`, `claude-mythos-5`, `claude-mythos-preview`

**Beta value.** Search the codebase for `mcp-client-2025-04-04`, the previous version of the feature, which is deprecated. Two newer values exist. The feature's metadata gives `mcp-client-2026-11-21` as its beta header, and the basic Python example for the connector sends `betas=["mcp-client-2025-11-20"]`.

**Server reachability.** Verify that every MCP server is publicly exposed through HTTP. Both the Streamable HTTP transport and the SSE transport are accepted. Any server that still runs locally over STDIO cannot be connected directly.

**Data retention.** Record that the connector is not eligible for zero data retention (ZDR) and that its data is retained under standard policy.